**Is there a cheat sheet mapping the Claude Enterprise custom-role REST paths to Python SDK methods?**

The Admin API has three read endpoints for custom roles, and a key with `read:members` can call all of them. `GET /v1/organizations/rbac_roles` lists the roles, `GET /v1/organizations/rbac_roles/{rbac_role_id}` returns one role, and `GET /v1/organizations/rbac_roles/{rbac_role_id}/permissions` returns what that role grants. In the Python SDK they sit under `client.beta.organization.rbac_roles`, in the same order:

```python
client = anthropic.Anthropic()
role_id = "rbac_role_01CdEfGhIjKlMnOpQrStUv"

roles = client.beta.organization.rbac_roles.list(limit=20)
role = client.beta.organization.rbac_roles.retrieve(role_id)
permissions = client.beta.organization.rbac_roles.permissions.list(role_id, limit=20)
```

All three only read. Custom roles can't be changed through the API, and the endpoints exist only for Claude Enterprise organizations.